A lab-results extractor needs Claude's output to match a fixed JSON shape, so its developer uses structured outputs and marks tools with `strict: true`. The organization has HIPAA readiness enabled, and she assumes that every part of a request is protected alike.

The schema is handled differently from the messages. With structured outputs, or tools using `strict: true`, the Claude API compiles JSON schemas into grammars and caches them separately from message content. These cached schemas do not receive the same protections for protected health information (PHI) as prompts and responses.

In practice she should treat the schema as a generic description of shape, with fields for things like test name and value, and never include PHI in it. The patient's actual results go in the prompt and come back in Claude's response, where HIPAA safeguards apply.